A hiking-itinerary app attached its own encryption key to its Claude Platform workspace and turned off review by Anthropic staff, but it never connected a bucket. The developer's architecture notes now describe the workspace as "zero retention."

That label is inaccurate. The setup is Enterprise Data Controls, a set of features for workspaces that are eligible for Enterprise Frontier Safeguards (EFS, in beta) but use Anthropic-managed storage instead. It allows a customer-managed key (CMEK) and, on Claude Platform, turning off Anthropic Human Review. Anthropic still stores the Sealed Safety Data, which is prompts, responses and model reasoning encrypted in Anthropic's format. Because of that, Enterprise Data Controls isn't EFS and isn't Zero Data Retention (ZDR). The notes should say "Enterprise Data Controls." To be on EFS, which is ZDR, the workspace needs its Sealed Safety Data written to storage that the company owns.